A lawyer who receives a summary needs to check its statements, and a legal summary depends on proper attribution to be credible and to comply with legal standards. The way to support that verification when summarizing with Claude is to ask for it in the prompt. Prompted this way, Claude can supply accurate citations for all of the legal points it mentions.